**Q: We made a Claude Code Security webhook for a single scan project and now want it to cover every project. I figured I'd just edit its scope and see that in the "updated" event. Right?**

No. The scope of a Claude Code Security outbound webhook can't be changed after the webhook is created. A webhook created as `single_project` stays that way, and the same holds for `organization_shared_projects` (any project in its workspace while shared with the organization) and `all` (any project in its workspace, shared or private).

In the Claude Compliance API feed, `GET /v1/compliance/activities`, the setting appears in the `scope` field of the `claude_code_security_webhook_created` activity. The `claude_code_security_webhook_updated` activity has no `scope` field. Creation records written before the field was introduced don't include it.